`session.status_idle` is the event type to filter on when you need to know why a Claude Managed Agents (beta) session went idle. List the session's events with three settings:

```
types = session.status_idle
order = desc
limit = 1
```

The parameter names vary by interface. With curl, the filter is `types[]`. The CLI takes `--type`, `--order`, and `--max-items`. In C# and Go, they are `Types`, `Order`, and `Limit`.